**Glossary: terms for web search streams and stream recovery on the Claude API**

Sample values come from Anthropic's Messages API example in which `claude-opus-5-6` streams a web search about New York weather.

**`ping`.** An event whose whole payload is `{"type": "ping"}`. It is not limited to the gaps between content blocks. In the example it lands inside the first text block, with a `text_delta` event on either side.

**`web_search_tool_result`.** The content block that holds search results in its `content` array.

**`web_search_result`.** One entry in that array. It gives the page's `title` and `url`, an `encrypted_content` string, and `page_age`. The example entry points to `https://world-weather.info/forecast/usa/new_york/may-2025/` and has a `null` page age.

**Interrupted stream.** A streaming request cut short by a network issue, a timeout or another error. On Claude 4.5 models and earlier it can be resumed where it broke off, which spares re-processing the entire response. Claude 4.6 and later models use the same capture-and-resume strategy with a different continuation request.

**Partial response.** Everything received successfully before the error. Capturing it is the first recovery step. Tool use and thinking blocks cannot be partially recovered, and resuming starts from the most recent text block.

**Continuation request.** The new API request that carries the partial response. Claude 4.5 and earlier take it as the start of a new assistant message. Claude 4.6 and later take it in a user message with an instruction to continue. Streams with structured outputs or strict tools are the exception, since their partial output is discarded and the request is sent again.